Counter mode (`/ip-legal:takedown --counter`) of the takedown skill in Anthropic's claude-for-legal ip-legal plugin closes its gate step with one instruction to Claude: "Do not write the final output without explicit engagement." The gate is the warning about perjury and federal court jurisdiction shown before a DMCA counter-notice is delivered. Until the user explicitly engages with it, the final counter-notice is not to be written.